Every Monday, a customer success manager named Kofi types out the week's meetings and the names of the people attending. He wonders whether linking his schedule to his sales plugin would save that typing, and what happens if he never links it.

The Common Room plugin, in the anthropics/knowledge-work-plugins repository, has an optional `~~calendar` connector, a placeholder for the calendar tool that the user connects. Two skills use it:

- **call-prep** automatically pulls attendee names from upcoming meetings.
- **weekly-prep-brief** fetches all external meetings scheduled in the next 7 days.

With a calendar connected, Kofi gets attendee names and his external meetings for the next 7 days without entering them. If no calendar is connected, both skills fall back to asking him for meeting details manually. They remain usable either way, since the calendar connector is entirely optional.